**How to put research on a Miro board with Claude**

One use case of the Miro connector for Claude, listed on the claude.com marketplace, is "Bring research onto the canvas". Claude researches a topic and lays out the findings on a fresh Miro board.

1. **Connect Claude to Miro.** The marketplace listing has an "Add to Claude" link.
2. **Pick the topic.** The listing's examples are competitors, user feedback, market trends and prior art.
3. **Ask for the findings on a new board.** Claude can present them as diagrams, sticky notes, tables, docs and images. A competitor study, for instance, might be requested as a table with supporting images.
4. **Share the result.** The listing describes the finished board as ready to share with a team.

Two of those formats, tables and images, have three tools each in the connector. For tables, the tools are `table_create`, `table_list_rows` and `table_sync_rows`. For images, they are `image_get_data`, `image_get_upload_url` and `image_get_url`.

A related use case covers the meeting that might follow the research. The connector lets Claude build other Miro boards from scratch, producing ready-to-run layouts for product strategy, sprint planning and retros (retrospectives). Those layouts draw on frames, sticky notes, cards, tables, docs and images. Frames and cards are named for session layouts but not for research boards, while diagrams are named for research boards.